Lena teaches pottery and runs a Discord community for her students. She is thinking of moving the weekly critique session to another day. Her first draft of a poll reads as though it pushes people toward the day she prefers, and she wants answers she can trust and make sense of.

She can turn to `discord-feedback-poll-design`, a skill in Discord Messages Skills by Automations.app, an independent plugin in the Claude marketplace. It designs neutral Discord community feedback prompts, poll questions and interpretable follow-ups. Neutral wording deals with her leading question, and interpretable follow-ups give her further questions whose answers she can read clearly. The skill also excludes three things: coercion, identity collection and fake engagement. Because the plugin is instruction-only, with no account connection or sending, Lena puts the poll into Discord herself.